A tattoo-studio scheduling startup sends Claude traces to three monitoring tools. To learn whether each feed is alive, the on-call developer logs in to all three and looks for recent data.

One screen answers that faster. In the Claude Console, the OpenTelemetry settings page (https://platform.claude.com/settings/opentelemetry) lists each destination, meaning an OTLP endpoint that receives spans from the Claude API. Its **Delivery** column shows one of four states:

* **Healthy:** the last delivery succeeded.
* **Failing:** the last delivery failed.
* **No data:** the API hasn't tried a delivery yet.
* **Disabled:** the destination doesn't receive spans. Hover over the word to see why.

The state can be up to a minute late, so wait that long after a change before trusting it. For a destination showing **No data**, send a Messages API request in a workspace that it covers and look again.